**Reusing a confidential OAuth app for a connector**

Say a product already signs people in with Claude through a confidential client, and the connector's authorization server will now share that OAuth app for beta sign-up from the connector. The server needs some means of proving that it acts as the app, for instance client assertions from Kubernetes, AWS, or Google Cloud, or a client secret. The app, in turn, has to accept that server as well, which the developer arranges in the app's client authentication.